Students using a shell scripting trainer complain that the commands they are supposed to copy show up as loose descriptions. The system prompt tells `claude-fable-5-1` to print each command in its notes between tool calls, and the app displays those notes.

On this model such notes are progress updates (beta), delivered in `thinking` blocks. The text that the app receives is a summary of what Claude wrote, normally a sentence or two, so it cannot be counted on to carry a command character for character.

When Claude must show exact text in the middle of a turn, such as code, the fitting design is a tool that sends the user a message. The developer defines that tool, tells Claude to use it for every command a student should run, and has the app display what Claude passes to it. Progress updates remain suitable for the status line.